**Our Windows virtual desktops wipe at sign-out, but we have roaming profiles, so Claude Desktop chats should follow the user, shouldn't they?**

Roaming profiles alone aren't enough. By default they leave out `%LOCALAPPDATA%`, and Claude Desktop on third-party (3P) needs that folder preserved. On Windows virtual desktops that reset when users sign out, keep each user's whole Windows profile, including `%LOCALAPPDATA%`, from one sign-in to the next. A profile container is one way to do it.

Users lose whatever isn't kept, such as chats, tasks, memory, designs, and slide decks. One caution on containers: FSLogix profile containers aren't enough where a user's data is in a `Packages` folder, because FSLogix doesn't keep the package's `LocalCache` folder.